**Q: If I remember right, Anthropic's modernization playbook called Claude Code a paradigm shift and mentioned Sonnet 4 and Opus 4.1. Correct?**

That is right. Anthropic's Code Modernization Playbook said that the emergence of tools like Claude Code "marks a paradigm shift in how organizations approach legacy system transformation." It described Claude Code, an agentic coding tool, as leveraging advanced coding models like Sonnet 4 and Opus 4.1, which were the two models it named as examples. The phrase "tools like Claude Code" makes the claim one about a class of agentic coding tools, with Claude Code as the named instance.